A startup selling a contract-summarizing app wants to advertise Anthropic's safeguards to its subscribers, and the founder assumes it is a setting anyone can enable.

Enterprise Frontier Safeguards (EFS), in beta on Claude Models on Google Cloud (Anthropic managed), is open only to eligible organizations. If Anthropic hasn't approved the startup's organization, the first step is to apply.

The founder's plan runs into another limit. EFS is for an organization's internal use only, unless Anthropic approves the company to offer EFS to its customers. Serving subscribers needs that approval.

Existing program memberships matter too. Some Anthropic access programs can't be combined with EFS, so the startup should tell its Anthropic account team or Anthropic support which programs its organizations use. The Cyber Verification Program is one that can be combined with EFS.